**`CLAUDE_CODE_VERSION` build argument**

`CLAUDE_CODE_VERSION` tells the Dockerfile for a Claude Code self-hosted runner image (public beta, Team and Enterprise plans) which release of `claude` to download. This command fills it with the current stable release number:

```bash
docker build \
  --build-arg CLAUDE_CODE_VERSION="$(curl -fsSL https://downloads.claude.ai/claude-code-releases/stable)" \
  -t <your-registry>/claude-runner:latest .
```

Running it again after a new stable release rebuilds the download layer with the newer binary. Supply a version number directly to pin a release for reproducible builds. Change `stable` to `latest` in the URL when you need something newer than the stable channel, for instance a release that a newly launched model requires.